An IT administrator at a shipping insurer is customizing the Claude Office add-in and wonders why the sign-in app that Anthropic already provides can't be used for everything. The claude-for-msft-365-install plugin, in the GitHub repository anthropics/financial-services, explains that several add-in manifest configurations require an Entra (Azure AD) app registration in the customer's own tenant, in place of Anthropic's default multi-tenant app.

There are two possible reasons. One is the token's `aud` (audience) claim, which in some configurations must match a resource that the customer controls. The other is location: the tenant may be in a sovereign cloud where Anthropic's app doesn't exist. If either applies to the insurer, the administrator registers an app in the insurer's own tenant, following the single set of registration steps that the plugin's per-feature docs link to.